How many tokens will a linked document add to a Claude conversation? Its size gives a rough answer. Dividing typical token counts by size produces about the same result each time: around 125,000 tokens for a 500 kB research paper PDF, around 25,000 for a 100 kB large documentation page, and around 2,500 for a 10 kB average webpage. Each comes to approximately 250 tokens per kB. The estimate applies to content retrieved by the web fetch tool (`web_fetch`) on Claude Platform.